An engineer at a furniture-rental company expects a switch somewhere that says "use a key" or "use Azure sign-in" for Microsoft Foundry. Her delivery-planning agents run on a self-hosted Claude Managed Agents server on Kubernetes with `inference.provider` set to `foundry`.

The choice is made by one environment variable. When `ANTHROPIC_FOUNDRY_API_KEY` is set, the server authenticates with that Foundry API key. When it is unset, the server gets a Microsoft Entra ID token instead.

She has a key, so on Kubernetes it goes in the `cma-server-upstream` Secret. Her server values file deserves a look first: with `earlierNames: true` there, that Secret has another name. On a Docker Compose install, the variable would be passed to the server in the Compose stack.